**Could Anthropic support link the Claude API organization we already run to our AWS account, so it becomes our Claude Platform on AWS organization?**

No. An existing Anthropic organization, including a first-party Claude API organization, can't be converted in place into a Claude Platform on AWS organization. Signing up always provisions a new organization tied to your AWS account.

Treat the project as a cutover to that new organization. Step one is creating it: open the AWS Console, go to the **Claude Platform on AWS** service page, and sign up. After that, you recreate workspaces and access, update your integration, and shift traffic over. Claude Enterprise (claude.ai) organizations have different account and migration behavior, so this plan doesn't describe them.